**Need a cheat sheet: 400 vs 401 vs 403 on the Claude Academy enrollments endpoint?**

These three errors from the Admin API's `GET /v1/organizations/academy/enrollments` point to different key problems.

- **400** `this endpoint is not supported for this organization type`: the key's organization isn't a Claude Enterprise organization. Switch to a key from one.
- **401**: the key isn't an Enterprise Admin API key, it was disabled or deleted, or only part of it was sent. Send the whole of an active Enterprise Admin API key; Console Admin API keys and Developer API keys don't work.
- **403** `Missing required scopes. Got: {scopes} Needed: {scopes}`: the key lacks the `read:academy` scope. Create a key that has it.